To save API calls, a car-rental company's data pipeline fetches each month's Claude costs per project once and never looks back. Which stored numbers can drift? In Claude Platform's usage and cost reports (beta, header `analytics-usage-cost-2026-08-24`), usage that was assigned to a project when it occurred stays in that project. The movable part is usage from before December 15, 2026 (UTC) that had no project when it occurred, such as usage from before a session was added to a project.

A past month's split by project can be calculated again. That early unassigned usage can then move into a project for the first time, into another project, or into the rows with no project. The pipeline should fetch `group_by[]=claude_project_id` results again for periods before that date. Unassigned usage from that date onward stays in the rows with no project.